The fast mode deprecation for Claude Opus 4.8 had two dates: it was announced on October 30, 2026, and removal was set for November 30, 2026. After removal, a request to `claude-opus-4-8` with `speed: "fast"` would return an error. Anthropic named one path for developers who wanted to continue using fast mode, which was to migrate to Claude Opus 5.5.